# Briefing: legal and compliance flags in the `brand-review` skill

**Subject.** The `brand-review` skill of the Marketing plugin, published in Anthropic's GitHub repository `anthropics/knowledge-work-plugins`.

**Purpose of the skill.** Its description names three occasions for use: checking a draft before it ships, auditing copy for voice consistency and terminology, and screening for unsubstantiated claims, missing disclaimers and other legal flags. This briefing covers the third.

**When the flags apply.** They are always checked. The skill instructs Claude to raise them whether or not brand guidelines are configured, so content that gets only the generic review is screened as well.

**The six flags.**

1. *Unsubstantiated claims.* These are superlatives, for example "best", "fastest" or "only", that appear without evidence or qualification.
2. *Missing disclaimers.* The concern is financial claims, health claims or guarantees that may need a legal disclaimer.
3. *Comparative claims.* A comparison with a competitor is flagged when it could be challenged.
4. *Regulatory language.* Some content may need compliance review, and the skill gives financial services and healthcare as examples.
5. *Testimonial issues.* Quotes and endorsements are flagged when they lack attribution or disclosure.
6. *Copyright concerns.* This flag covers content that appears to be closely paraphrased from other sources.

**How the flags are worded.** Several definitions are conditional: a claim "may need" a disclaimer, a comparison "could be challenged", content "may need" compliance review, and text "appears to be" closely paraphrased.